Not every key that calls the Claude API is of the same type. One type is the personal key. Another is the service account key, named after service accounts, which are non-person identities in an organization that each have a name. Both fall under the Developer API key, the kind of Claude Platform key used with Messages, Files, Managed Agents, and the other APIs that call Claude.